A marketing manager built a campaign tracker in Claude. Her teammate says he can't see it, and an outside freelancer needs to check the launch dates.

Nothing is broken: sheets in Claude Sheets start private to the person who creates them. Claude Sheets is the spreadsheet built into Claude, in beta on Pro, Max, Ultra, Team, and Enterprise plans. To share, she opens the sheet and clicks "Share." Giving her teammate "Can edit" access lets him work alongside her and Claude.

For the freelancer, "Anyone with the link" can be enough, with two limits: the sheet opens only for people signed in to Claude, and they can only view it. Some options, including comments, aren't available to people from outside her organization, so the freelancer can't leave feedback as cell comments.